Given two evals that could both guide improvements to a Claude-powered app, favor the one whose score truly depends on the part being tuned, whose results hold steady over a small number of repeated runs, and whose wins can be examined and explained. The same test works for choosing a slice of one eval. Together these qualities identify the option with the most signal per token, which is the one to hill-climb on.